The card fence in the Chat SDK × Claude Managed Agents quickstart is a ` ```card ` block of JSON that the web page turns into a styled box with a link. Before the JSON becomes a link, the page validates it strictly, checking that the stats are numeric and that the session ID has the right shape. The reason is that text written by the agent passes through the same renderer, so a prompt-injected web page could imitate the fence. The quickstart's `skill.md` puts the worst case after validation at a cosmetic box linking to the Anthropic Console.